A grants coordinator at a community arts nonprofit was worried after hearing that her organization might let Claude remember things across her chats. She wondered whether a colleague at the next desk would start seeing what Claude had picked up about her work.

The feature in question is memory, which an organization on a Claude Team or Enterprise plan can choose to turn on. When it is on, memory is private to each person, so her colleagues do not see hers and she does not see theirs. There is one caveat she should know: memory is included in organization data exports. On both plans the Primary Owner, the single top-level role in the account, can run an organization-wide data export, and her memory would be part of it.